**Q: Is there a ready-made Claude skill for valuation work in Anthropic's cookbooks, and where does it live?**

Yes. Anthropic's claude-cookbooks GitHub repository contains a custom skill named `creating-financial-models`, defined in `skills/custom_skills/creating-financial-models/SKILL.md`. A skill is an organized package of instructions, executable code and resources that Claude can discover and load for a specific kind of task. This one carries the title "Financial Modeling Suite" and is meant for investment analysis, valuation and risk assessment. It covers four capabilities: discounted cash flow (DCF) analysis, sensitivity testing, Monte Carlo simulations and scenario planning. Its frontmatter reads:

```
---
name: creating-financial-models
description: This skill provides an advanced financial modeling suite with DCF analysis, sensitivity testing, Monte Carlo simulations, and scenario planning for investment decisions
---
```